The `status` field on a call's first `tool_result` decides whether a custom tool call becomes async in the Claude Messages API. With `status: "running"`, the call can take more results later. Without `status`, the result is final, whatever its `content` says about work that has just begun, and a second result for that call must be dropped.

```json
{
  "type": "tool_result",
  "tool_use_id": "<id of the call>",
  "status": "running",
  "content": [{"type": "text", "text": "The backup has started."}]
}
```